Given a session ID like `sesn_abc123`, how does Ruby code see that session's files? Claude Managed Agents answers through the files API, with the session ID serving as the scope of the listing and the Managed Agents beta named in the same request. The Ruby SDK expresses this as `client.beta.files.list`, with the ID in `scope_id:` and `"managed-agents-2026-04-01"` in the `betas:` array:

```ruby
files = client.beta.files.list(
  scope_id: session.id,
  betas: ["managed-agents-2026-04-01"]
)
```